An infrastructure engineer runs Claude on Google Cloud's Agent Platform in several regions. She has created a new storage bucket for one region and wants the project to use it, but she worries that sending a change for that region will reset the others.

The Claude API beta reference lists Update Google-Managed Project Data Controls for this job:

```
POST /v1/organizations/providers/google/projects/{project_number}/data_controls
```

The call turns a control on or off, or changes the key or bucket set for a region. Controls and regions that a request leaves out stay as they are, so she includes only the region that she is changing. To see the project's encryption keys and storage buckets with each region's status, she can send a `GET` to the same path, which is Get Google-Managed Project Data Controls.